**The Video SDK Windows samples guide in the Zoom plugin**

The Zoom plugin, a Claude plugin for planning, building and debugging Zoom integrations, sits in the partner-built folder of Anthropic's knowledge-work-plugins GitHub repository. Its Video SDK Windows skill includes a file, `references/samples.md`, titled "Official Sample Applications". This reference guide describes Zoom's official Windows sample applications for the Video SDK, lists what each one does, and points to the repository that holds them: https://github.com/zoom/videosdk-windows-rawdata-sample.